A developer at a company that manages Zoom sub accounts for its customers is porting a usage report from the company's own account to those sub accounts. She wants to know whether every call in the report has a counterpart there.

For sub accounts, the relevant classic OAuth scope (named app permission) is `dashboard:master`, described as "View sub account's Dashboard data". In the classic-scopes reference of the partner-built Zoom plugin for Claude, in anthropics/knowledge-work-plugins, it lists the same Dashboard APIs as `dashboard:read:admin` with one exception. List meetings appears under `dashboard:read:admin` but not under `dashboard:master`.

The others carry over, including List webinars, Get meeting details, List meeting participants and Get chat metrics. She should check any step of her report that begins by listing meetings, because that API is missing from the reference's `dashboard:master` entry.